**Using fast mode on Opus 4.6 in Claude Code**

Fast mode on Opus 4.6 took two slash commands under the instructions given with Claude Code 2.1.154 (May 28, 2026): select the model, then enable the mode.

```text
/model claude-opus-4-6[1m]
/fast on
```

This sequence took over from an environment variable that the same release deprecated and that stopped doing anything when version 2.1.160 removed it on June 2, 2026. That variable was `CLAUDE_CODE_OPUS_4_6_FAST_MODE_OVERRIDE`.